**Q: Our Claude Code runners live in Kubernetes, and I'm meant to do a baseline run of the egress check for the self-hosted Agent Proxy before testing the real restrictions. What sort of pod should I use?**

That baseline is the control run, which executes `egress-check.sh` outside the runner egress rule (the rule limiting what runners can reach). For the self-hosted Agent Proxy, currently in public beta, prepare the control pod this way:

* Put it in another namespace than your runners.
* Give it default DNS settings and no egress policy.
* Leave the init container off.
* Set its `net.ipv4.ping_group_range` sysctl to `0 2147483647`.

Wait until the pod is running, then run the script in it with `kubectl exec`. For a pod, the script's `NODE` value is set before each run, once the pod is running.